**Environment configuration and sandbox provisioning in Claude Managed Agents**

An environment in Claude Managed Agents (beta) is the configuration for where sessions run, and it determines how the sandbox is built. The service provisions that sandbox when an application sends a user event to a session, a running agent instance that references the environment. This Python SDK call defines a cloud environment with `limited` networking and package managers allowed:

```python
from anthropic import Anthropic

client = Anthropic()

environment = client.beta.environments.create(
    name="quickstart-env",
    config={
        "type": "cloud",
        "networking": {"type": "limited", "allow_package_managers": True},
    },
)
```